**When Code Mode code asks to leave the sandbox**

JavaScript that Claude writes in Claude Code's experimental Code Mode can request that a shell command run outside the sandbox. If the session is in auto mode, the only classifier review is of the code that makes this request, and no second review follows for the individual command. To have such commands stay sandboxed regardless of what the code requests, turn on strict sandbox mode.